**After many years in the classroom, I'm wary. Does Claude Academy's course for K-12 educators expect me to hand my professional judgment over to AI?**

It doesn't. One of the key takeaways in Claude Academy's "AI Fluency for K-12 Educators" course is that AI accelerates your work but does not replace expertise. You are still the decision-maker.

The course's own demonstration follows that division of labor. Ms. Okafor, a 7th grade science teacher, has AI draft a differentiated informational text, and then she uses her content expertise to evaluate and revise it. The AI contributes the draft, while the teacher's pedagogical judgment helps turn that generic draft into material that fits a real classroom.